**Diagnosing a 400 response when listing skills**

When a request to `GET /v1/skills` (List Skills, a beta endpoint of the Claude API) fails with HTTP status 400, the status alone does not distinguish between the endpoint's listed errors, because both use that status. Read `error.details.error_code` in the response body to tell them apart. The values listed for this endpoint are `organization_on_hold` and `claude_code_key_creator_not_member`. Error handling should also cover the general HTTP errors, since List Skills can return those as well.